**Web search and web fetch run on Anthropic's servers, so my Managed Agents sandbox's network allowlist can't affect them. Correct?**

Half right. In Claude Managed Agents, `web_search` and `web_fetch` do run on Anthropic's servers, but an environment with `limited` networking applies its `allowed_hosts` list to them too.

The two tools react differently. When `web_fetch` is called on a URL whose host `allowed_hosts` does not match, the agent receives an error result. `web_search` leaves out any results that come from unmatched hosts. With `"allowed_hosts": ["api.example.com"]`, for instance, fetching a page from `www.example.com` returns an error result, and search results from that host are omitted. If fetches fail or searches look thin, check the environment's allowlist.